"Giving Claude a zoom tool for reading fine image detail" is a Claude Cookbook notebook, published November 22, 2025, that builds a zoom tool in Python. The tool lets Claude ask for a closer look at one region of an image. On each request, it crops that region out of the full-resolution original image and returns the crop magnified, which makes the small detail legible. The notebook runs on claude-fable-5 and uses charts as its running example.